**Q: While a tool call is in flight on the Claude API with thinking on, is anything exempt from the token limit or the output bill?**

Nothing is. In the turn where Claude requests the tool and the turn where you return the `tool_result`, every input and output component counts toward the context window. Every output component is billed as output tokens, which covers the thinking, the text response and the tool use request.

Relief comes only at the next `user` turn, and only on models that strip previous thinking blocks, such as Claude Haiku 4.5. There, the previous thinking tokens stop counting, while all other earlier blocks still do. On models that keep previous thinking, such as Claude Sonnet 4.6, the old thinking continues to count unless thinking block clearing removes it.